`slack_read_channel` is the tool that Claude is told to use in step 2 of `summarize-channel`, a command in the partner-built Slack plugin (anthropics/knowledge-work-plugins) that summarizes recent channel activity. The step comes after Claude has found the channel ID. The instruction reads: "Use the `slack_read_channel` tool to read recent messages from the channel (default limit of 100 messages)."